Raw manifests are how a seafood exporter ships everything, so its Claude Enterprise MCP tunnel went in through `kubectl apply`. The address turned out to be wrong, and the operator is hunting for a way to trigger the installer again.

There is nothing to trigger. An install made with `kubectl apply` always uses your own server certificate, and the setup component doesn't run with that option. After editing the wrong `tunnel.domain` or `tunnel.id`, and getting credentials for the correct tunnel if they're needed, do this:

1. Check the certificate against the correct domain.
2. If a check fails, renew your server certificate for that domain.
3. Apply the change in the cluster.

Finish by testing the tunnel with a tool call. On a research preview tunnel, these steps hold only from release 3.0.0 on.